Someone who keeps images, videos and files in Cloudinary and wants tools in Claude for managing them can find an MCP server for that purpose in the Claude marketplace. Its page, at claude.com/marketplace/plugins/cloudinary-asset-management, offers an "Add to Claude" link. The marketplace entry is titled Cloudinary Asset Management, and the server behind it is called the Cloudinary Asset Management MCP Server.